**Memo: data rules for the weekly capacity sheet**

To the analyst taking over the sheet: its numbers come from the organization list endpoint of Claude Platform's Rate Limits API, read with Admin API credentials. Three rules keep it accurate.

**One row per group, not per model string.** A `model_group` entry's `models` field holds every ID and alias counting against that group, so a dated ID like `claude-sonnet-4-5-20250929` and an undated alias like `claude-sonnet-4-5` are both the kind of string you will see there. When a team reports the model string that it sends to the Messages API, find the entry containing it. There is exactly one. Build a separate tab for each organization, because `models` reflects only the models that the organization can access.

**Never accept a truncated export.** If your HTTP tool omits `limit`, every remaining entry arrives at once and `next_page` is `null`. If it sets `limit` (1 to 1,000) and the list is cut short, it must pass the `next_page` cursor as `page`, keep the filters unchanged, and loop until no cursor is left.

**Fill the batch tab from the Python SDK.** Iterating over the result fetches extra pages automatically:

```python
client = anthropic.Anthropic()

rate_limits = client.organization.rate_limits.list(group_type="batch")

for entry in rate_limits:
    names = ", ".join(entry.models) if entry.models else ""
    for limit in entry.limits:
        print(entry.group.type, names, limit.type, limit.value)
```

Keep the `if entry.models` test, which leaves the names column blank for an entry that lists no models.